Only the top 5-10 similar trials, each in structured summary form, are saved once Claude finishes researching for a protocol with the clinical-trial-protocol skill in Anthropic's healthcare plugin; any fuller detail about those trials is dropped. Saved alongside them are the key facts about the FDA regulatory pathway and the recommendations on study design and endpoints. This data retention rule governs the skill's research summary waypoint, the JSON file named `waypoints/01_clinical_research_summary.json`.